**What kind of work is Claude Fable 5.2 actually meant for? I see it listed among Anthropic's models and can't tell where it fits.**

Anthropic built Claude Fable 5.2 for demanding reasoning and for long-horizon agentic work, meaning tasks in which the model keeps working toward a goal over an extended stretch. Three typical uses show the range. One is an agent session that keeps running for hours. Another is deep research that takes multiple steps. The third is analysis that ends in a finished deliverable, such as a document, a spreadsheet, or a slide deck. If your project resembles one of these, Claude Fable 5.2 is the model designed for it, and its ID on the Claude API is `claude-fable-5-2`.